Three complaints sit on the board of Viktor's team, which runs a recipe app on Claude through Amazon Bedrock. Some replies are longer than needed. A structured recipe card spills into a second card. Claude sometimes keeps writing after the divider line that should close its answer.

All three match the uses that the Claude with Amazon Bedrock course on Claude Academy lists for stop sequences, which are strings that make Claude end its response as soon as it generates one. They help control the length of responses, they stop output at natural breakpoints in structured text, and they prevent Claude from continuing past specific markers or delimiters. The team passes the relevant strings as a list in `stopSequences` inside `inferenceConfig` when calling `client.converse`. Claude returns what it generated up to that point, without the stop sequence itself.